# Briefing: deploying the Claude add-in to Outlook

**Separate manifest.** Outlook cannot reuse the manifest built for Excel, Word and PowerPoint. Those three share Microsoft's `TaskPaneApp` schema and are built with the `office` host argument from `pivot.claude.ai/manifest.xml`. Outlook mail and calendar use the distinct `MailApp` schema, so the claude-for-msft-365-install plugin's `build-manifest.mjs` builds them with `outlook` from `pivot.claude.ai/manifest-outlook-3p.xml`.

**Graph consent.** The add-in reads the user's mailbox and calendar through Microsoft Graph. That access needs a one-time, tenant-wide admin consent, whichever cloud serves the model. Run `/claude-for-msft-365-install:consent` before deploying, or every user sees "Need admin approval" on first open.

**Which Entra app.** With `graph_client_id` unset, the add-in uses Anthropic's multi-tenant app. Where policy forbids consenting to a third-party app, set the key to the client ID of the organization's own single-tenant Entra app. That app needs admin consent and these delegated permissions: Mail.ReadWrite, Calendars.Read, People.Read, User.Read and offline_access.

**Sovereign tenants.** Anthropic's app exists only in the commercial cloud, so GCC-High, DoD and 21Vianet tenants must supply `graph_client_id`. Most need no cloud config beyond that, because at sign-in the add-in detects the national cloud from the authority host Office reports and resolves the matching Graph and Entra endpoints. A GCC-High build looks like this:

```bash
node "${CLAUDE_PLUGIN_ROOT}/scripts/build-manifest.mjs" outlook manifest-outlook.xml \
  <provider keys> entra_sso=1 graph_client_id=<your-app-guid>
```

A US Gov DoD tenant runs the same command with `graph_cloud=us-gov-dod` added at the end.